**I'm nervous about rerunning the parsing cell in the Claude Cookbook's synthetic test data notebook. Doesn't it grab Claude's plan from every response and clobber the edits I made?**

It doesn't. The Python notebook "Generate synthetic test data for your prompt template" does search each response for the plan, the text between `<planning>` tags, but it only stores the match when no plan exists yet:

```python
planning_match = re.search(r"<planning>(.*?)</planning>", result, re.DOTALL)
if planning_match and not planning_text:
    planning_text = "<planning>\n" + planning_match.group(1).strip() + "\n</planning>"
```

Here `result` is the output of the notebook's `get_test_data` helper. On the first run `planning_text` is `None`, so the plan is saved. After that, `not planning_text` is false, so an existing or edited plan is not overwritten when you run the cell again.